A scheduled deployment for a self-hosted Claude Managed Agents server is created the same way as on the hosted service, after you point your client at your own server. It runs an agent at set times. The self-hosted server adds two limits: the initial events have to be user messages, and the resources have to be memory stores. Repositories and uploaded files therefore can't be attached.